Start from the organization that carries your customers' traffic when you want to create or link a separate organization for your staff's use of Claude. With it selected in Anthropic's Verification Portal, look under **Programs** for the setup steps, which are on the **Enterprise Frontier Safeguards** card. EFS is in beta. Whichever option you pick, creating or linking, the resulting link is irreversible.